`name@synced` is the form in which a plugin synced from claude.ai appears in Claude Code cloud sessions as of version 2.1.239. A synced plugin can be switched on or off by that name:

```bash
claude plugin enable <name>@synced
claude plugin disable <name>@synced
```

If the user has installed a plugin with the same name, the synced plugin never overrides it.